**Top level of `findings.json` in asset-comps**

`findings.json` is the Phase 2 file of the asset-comps skill in Anthropic's anthropics/life-sciences repository, written and updated during the research phase. It holds six parts: `researched_on`, `subject_asset`, `landscape`, `competitors`, `coverage` and `anomaly_flags`. The date field has this form:

```json
"researched_on": "[YYYY-MM-DD, or the first and last day if enumeration and research took several]"
```

The subject asset, which is the drug being analyzed, has efficacy and safety entries that use the same shape as a competitor's.